`BetaAnalyticsCostGroup` is an object type belonging to the Claude API's beta organization analytics cost endpoint, `GET /v1/organizations/analytics/cost`, which reports cost in USD across a date range by dimension. The object holds the dimension values that a single cost row is broken out by. Among those dimensions are `cost_type` and `token_type`.